**Made a plugin required org-wide, but our pilot testers didn't get that**

*We trialed a Claude Enterprise plugin with a Pilot group set to `available`. I've now set the whole organization to `required` through the Plugins API. Surely the higher value covers Pilot too?*

It doesn't. A group's installation setting takes the place of the organization-wide value for that group's members; the two are not combined. With the organization at `required` (installed, not removable) and Pilot at `available` (installable on request), Pilot members get `available`.

Graduating an organization-owned plugin from a pilot takes two steps in this order: set the organization-wide value, then remove the group's setting. You have done the first, so finish with `DELETE /v1/organizations/plugins/{plugin_id}/installation_settings/{target}` for the Pilot group.